Grace manages a small team that maintains a hospital scheduling application, and two junior developers joined last month. She would like them to finish their tickets with Claude Code and also understand why the code is built the way it is.

Anthropic's Explanatory Output Style plugin addresses both aims. When enabled, it automatically adds instructions at the start of each session that encourage Claude to do three things:

1. Provide educational insights about implementation choices.
2. Explain codebase patterns and decisions.
3. Balance task completion with learning opportunities.

The third item matters to Grace, since the instructions set finishing the work alongside teaching. Her developers need not type these requests each time, because the plugin supplies them on its own. Before the team installs it, Grace should weigh the README's warning that the additional instructions and output carry a token cost.